A developer who wants Claude's pull request reviews to run at different times, or to be more or less thorough, needs someone with the right role to make the change. Both the timing and the thoroughness of reviews are set repository by repository. In Claude's managed Code Review service for GitHub, those settings belong to an Owner or a Claude Ship admin.